Which of an organization's workspaces does a given OpenTelemetry destination cover? In the Claude API's Telemetry Destinations endpoints, the answer takes one of three forms, and each form has its own type name:

```
TelemetryDestinationWorkspacesAll
TelemetryDestinationWorkspacesInclude
TelemetryDestinationWorkspacesExclude
```

The `include` and `exclude` forms come with a workspace list. All three variants together make up the type that describes a destination's workspace coverage, which is called `TelemetryDestinationWorkspaces`.